**Q: Can I ask Claude how my Attentive messages performed, or is the plugin only for building things?**

You can ask about results too. Reporting is one of the key features on the Claude marketplace listing for Attentive. Through the Attentive MCP server, which connects your Attentive account to Claude and other AI assistants, you can query the performance of both campaigns and automated journeys. The queries use the metrics available for your account, so the account determines which numbers you can get. The server's tool list includes `get_campaign_metrics`. The listing presents analysis as part of the overall purpose: marketers can build, launch and analyze messaging programs by describing what they want in plain language.